**Credential guide: which secret goes where in the OpenShell quickstart**

Three kinds of credential appear in the quickstart that pairs Claude Managed Agents with NVIDIA OpenShell sandboxes, found in anthropics/claude-quickstarts. Each has its own path.

**The `ant` CLI login.** The host check expects `ant auth status` to show a login. A user without one has two options: run `ant auth login`, or export `ANTHROPIC_API_KEY`. The `.env` file is not a third option, as the CLI does not read it.

**The environment key.** A self-hosted environment is a work queue from which the user's machines claim sessions. On the host, `start.sh` runs `ant beta:worker poll` against that queue, using the environment key. The key is stored in `.env` as `ANTHROPIC_ENVIRONMENT_KEY`, and it never enters a sandbox.

**The session token.** For each work item, the script `on-work.sh` runs once. It hands that session's token over stdin to the worker, `ant beta:worker run`, which runs inside the session's OpenShell sandbox. From there the worker can reach Anthropic by six routes: four on its own session, and two on work items in its environment.

The quickstart's setup skill, `openshell-sandbox`, tells Claude never to print the environment key or a session token, and to have the user paste the key into `.env` personally. The key's presence can be confirmed with a command that prints a count and not the value:

```sh
grep -c '^ANTHROPIC_ENVIRONMENT_KEY=.' .env    # 1
```

A related rule in the same skill has Claude ask permission before installing anything, because OpenShell's installer adds a system package and starts a service.